**Owner-provisioned skills (Claude Team and Enterprise)**

An owner-provisioned skill is one that an organization owner distributes on a Claude Team or Enterprise plan. Only owners can share a skill this way. Because the owner uploads it directly, there is no separate approval step. The skill shows up in everyone's skills list under Customize > Skills. Recipients have one control over it: they can disable it. Removing it is not an option for them.